**Why device identity determines the connector choice**

A token exchange that runs on a server carries no device identity. For that reason, the Anthropic-hosted remote Microsoft 365 connector for Claude Desktop on third-party inference can't support device-based Conditional Access. An organization that relies on device-based Conditional Access gets support through brokered sign-in, provided its devices are managed Windows or Mac machines. That capability belongs to the local Microsoft 365 connector, which runs on the user's device as part of Claude Desktop.